**Questions from a new Team plan member about Claude artifacts**

*Can an artifact post to Slack or update Asana for me?*
Yes. An artifact, such as a dashboard or small tool that Claude builds, can read from and write to the apps you've connected to Claude, including Asana, Google Calendar, and Slack. Custom connectors you've set up work too. Besides Team, this is on Pro, Max, Ultra, and Enterprise plans, on Claude on web and desktop, and it isn't on Free.

*Does my company have any say in that?*
On Team and Enterprise plans, an owner has an organization-wide off switch tied to how artifacts use connected apps. Owners can read about it in the Artifacts admin guide for Team and Enterprise plans.

*Can an artifact accept files?*
It can include an upload control for files such as images, PDFs, or spreadsheets saved as CSV. Uploading is open to the artifact's owner and to people in your organization who can edit it.

*Why would a 5 MB logo be too large when a 15 MB PDF is fine?*
If the logo is an SVG image, its limit is 2 MB, while other files can be up to 20 MB each. The artifact as a whole can hold up to 5000 files and 1 GB.

*I spend my day in Claude Code. Can I make designs and docs there?*
Use `/design` for Claude Design, or ask Claude for a doc. In the terminal you get a link to open the doc on the web, and on desktop it opens in the side panel.